**Replay as the way to edit history on a thread**

Replay, sending the full conversation in a new create request, does more than recover from errors on Claude Messages API message threads (beta). It is also how an earlier message gets changed, because a later request on a thread can't alter one. Async tools call for this after a response that you leave out, when the `user` message sent last has to be modified. Make the edit in your own copy, then replay it in a new thread.